`output_config.effort` on Amazon Bedrock (bedrock-runtime) raises or lowers the tokens Claude spends on a Messages API response. The Messages API is the only API listed for effort on this platform. It works with Claude Fable 5.2, Claude Mythos 5.2, Claude Fable 5.1, Claude Mythos 5.1, Claude Fable 5, Claude Opus 5.6, Claude Opus 5.5, Claude Opus 5, Claude Opus 4.8, Claude Opus 4.7, Claude Opus 4.6, Claude Opus 4.5, Claude Sonnet 5.6, Claude Sonnet 5.5, Claude Sonnet 5, Claude Sonnet 4.6 and Claude Haiku 5.5.